**Copy branch name** is the option that appears when you click the branch name in a session in Claude Desktop's Code tab. It is the first step in fixing "Branch doesn't exist yet", a message shown when you open a cloud session in the Claude Code CLI and the session's branch is absent from your machine. After copying the name, fetch the branch locally:

```bash
git fetch origin <branch-name>
git checkout <branch-name>
```